**Worked example: from five Wikipedia pages to five ReAct agents**

The Claude Cookbook recipe "Multi-document agents" (published March 2, 2024) uses Python and LlamaIndex to turn each document in a collection into an agent. Its collection is the Wikipedia pages for Toronto, Seattle, Chicago, Boston and Houston, fetched through the Wikipedia API and written to `data/{title}.txt`. Each file is loaded separately, so the `city_docs` dictionary has one entry per city.

```python
from llama_index.core import SimpleDirectoryReader, SummaryIndex, VectorStoreIndex
from llama_index.core.agent import ReActAgent
from llama_index.core.tools import QueryEngineTool, ToolMetadata
from llama_index.llms.anthropic import Anthropic

llm = Anthropic(model="claude-opus-5-5")
wiki_titles = ["Toronto", "Seattle", "Chicago", "Boston", "Houston"]

city_docs = {}
for wiki_title in wiki_titles:
    city_docs[wiki_title] = SimpleDirectoryReader(
        input_files=[f"data/{wiki_title}.txt"]
    ).load_data()

agents = {}
for wiki_title in wiki_titles:
    vector_index = VectorStoreIndex.from_documents(city_docs[wiki_title])
    summary_index = SummaryIndex.from_documents(city_docs[wiki_title])
    vector_query_engine = vector_index.as_query_engine()
    summary_query_engine = summary_index.as_query_engine()

    query_engine_tools = [
        QueryEngineTool(
            query_engine=vector_query_engine,
            metadata=ToolMetadata(
                name="vector_tool",
                description=(f"Useful for retrieving specific context from {wiki_title}"),
            ),
        ),
        QueryEngineTool(
            query_engine=summary_query_engine,
            metadata=ToolMetadata(
                name="summary_tool",
                description=(f"Useful for summarization questions related to {wiki_title}"),
            ),
        ),
    ]
    agents[wiki_title] = ReActAgent.from_tools(query_engine_tools, llm=llm, verbose=True)
```

Take Chicago's pass through the second loop. The Chicago text is indexed as a `VectorStoreIndex` and as a `SummaryIndex`, and each index is converted into a query engine. A `QueryEngineTool` wraps each engine so that an agent can call it, and `ToolMetadata` supplies the name and description. Chicago's `vector_tool` is described as useful for retrieving specific context from Chicago, and its `summary_tool` as useful for summarization questions related to Chicago.

`ReActAgent.from_tools` then combines both tools with `llm`, which is Claude Opus 5.5. A ReAct agent alternates thoughts, tool actions and observations. When the loop ends, `agents` holds five of them, keyed by document title, so `agents["Chicago"]` is the Chicago agent.